**Q: SSH session in Claude Desktop's Code tab. No Dev servers menu, and Claude won't open my app. Bug?**

No, SSH sessions work this way. Claude doesn't have the Browser pane's tools in an SSH session, so it can't open your app in the pane, and it can't auto-verify its changes there. The pane's **Dev servers** menu is unavailable too, and so are the preview servers you configured.

You can still look at the app yourself in two steps. First, start the app's server on the remote machine. Then forward that server's port to your own computer.